`increase_requests.approve` in the Python SDK approves a Claude Enterprise member's pending request for a higher spend limit. It takes the request ID and the new cap as `amount`, a decimal string in minor units such as cents.

```python
client = anthropic.Anthropic()

increase_request = client.beta.organization.spend_limits.increase_requests.approve(
    "slir_01AbCdEfGhIjKlMnOpQrSt", amount="75000", suppress_notification=True
)
```

The opposite outcome uses that same ID with the Spend Limits API's deny endpoint, `POST /v1/organizations/spend_limit_increase_requests/{id}/deny`. Both actions require the `write:spend_limits` scope on an Enterprise Admin API key.